**A debug panel that can't show the advice**

An engineer on a spreadsheet-modeling assistant wants a debug panel that prints what a consulted model told the main model, so the team can compare the suggestion with the final formula. The assistant runs on Claude Sonnet 5.6 and uses the advisor tool, a beta feature in which another model gives advice. The engineer searches the response for readable advice text and finds none.

This is expected. When Claude Sonnet 5.6 uses the advisor tool, the advice comes back encrypted in an `advisor_redacted_result` block, and application code can't read it. The panel can show that such a block appeared in the response, but it can't display, search or log the advice as readable text.

Any parsing code that expects readable advice needs to change when moving to Claude Sonnet 5.6. The team can review the assistant's own visible output, such as the final formula.